**Who stitches the message fragments together in a live preview?**

The SDK does. A live preview in Claude Managed Agents shows an agent's message as it arrives in deltas, meaning partial pieces, and Go code has no concatenation to write. Two preparations make it work in the beta Anthropic Go SDK. Ask for `"agent.message"` deltas through `EventDeltas` as the stream opens, and declare an accumulator of type `anthropic.BetaManagedAgentsEventAccumulator` that receives every event.

```go
var acc anthropic.BetaManagedAgentsEventAccumulator

stream := client.Beta.Sessions.Events.StreamEvents(ctx, session.ID, anthropic.BetaSessionEventStreamParams{
    EventDeltas: []anthropic.BetaManagedAgentsDeltaType{"agent.message"},
})
defer stream.Close()
for stream.Next() {
    acc.Accumulate(stream.Current())
}
if err := stream.Err(); err != nil {
    panic(err)
}
```